# Decision Guide: Finding Out What Happened in Zoom

An integration that reacts to Zoom activity has several mechanisms to choose from. This guide reflects the `build-zoom-rest-api-app` skill in the partner-built Zoom plugin (anthropics/knowledge-work-plugins).

**If you are considering a timer that queries the API,** choose events instead. Polling, such as calling `getMeetings()` every minute, wastes API quota. That quota is shared: Zoom applies rate limits per account rather than per app, so one heavy app can impact its neighbors on the same account. The skill's advice is to monitor the `X-RateLimit-Remaining` headers proactively.

**If you want real-time notifications,** use webhooks, which cover 100+ event types. The skill's example handler inspects the event name, hands off the payload and answers with status 200:

```javascript
app.post('/webhook', (req, res) => {
  if (req.body.event === 'meeting.started') {
    handleMeetingStarted(req.body.payload);
  }
  res.status(200).send();
});
```

**If you have no public endpoint,** WebSockets provide persistent event streaming without one.

**If you want flexible queries,** GraphQL offers a single endpoint at `v3/graphql`. It is in beta.

**If you need a recording file,** request its `download_url` with a Bearer token. These URLs may redirect, so the client must always follow redirects, which `curl` does with `-L`:

```bash
curl -L -H "Authorization: Bearer ACCESS_TOKEN" "https://zoom.us/rec/download/..."
```

**If you need files or archives transcribed,** AI Services / Scribe does that through Build-platform endpoints authenticated with JWT.